**Q: Newbie here. I filled in `mail.username` on our self-hosted Claude Managed Agents server, but I can't work out where the password goes. Now the log has `mail.username is set and the mail password is not`.**

The password goes in an environment variable named `CMA_MAIL__PASSWORD`, with two underscores before `PASSWORD`. The message means that the server found a username and no password to go with it.

You can clear it in either of two ways: set `CMA_MAIL__PASSWORD` to the mail account's password, or remove `mail.username` from the settings. Then restart the server. As a mail error, this message also shows up when you run the `check-mail` command.